**How to give a service synchronous inference on one Claude Platform on AWS workspace**

This procedure builds a minimal IAM policy for a service that calls `POST /v1/messages` in a single production workspace.

**Step 1: Get the workspace ARN.** It has the form `arn:aws:aws-external-anthropic:{region}:{account-id}:workspace/{workspace-id}`, where the region is the one the workspace is bound to and the ID starts with `wrkspc_`.

**Step 2: Allow five actions on that ARN.**

```json
{
  "Version": "2012-10-17",
  "Statement": [
    {
      "Effect": "Allow",
      "Action": [
        "aws-external-anthropic:CreateInference",
        "aws-external-anthropic:CountTokens",
        "aws-external-anthropic:GetModel",
        "aws-external-anthropic:ListModels",
        "aws-external-anthropic:GetWorkspace"
      ],
      "Resource": "arn:aws:aws-external-anthropic:us-west-2:123456789012:workspace/wrkspc_01AbCdEf23GhIj"
    }
  ]
}
```

**Step 3: Check how the service authenticates.** The policy above assumes AWS SigV4. A service that uses an API key also needs `CallWithBearerToken`, an action that maps to no route and does not bind to a workspace ARN. Adding it to the action list in step 2 would not grant it, so append a second statement:

```json
{
  "Effect": "Allow",
  "Action": "aws-external-anthropic:CallWithBearerToken",
  "Resource": "*"
}
```

Skip this statement for a role that uses SigV4 alone.

**Step 4: Decide whether the service lists workspaces.** `ListWorkspaces` is account-scoped, so a workspace ARN in `Resource` filters it out. This happens silently even when the allowed action is `aws-external-anthropic:*`, and it equally affects `CreateWorkspace`, the encryption key actions, and the account-scoped telemetry destination actions. If the service account must enumerate workspaces, add one more statement:

```json
{
  "Effect": "Allow",
  "Action": "aws-external-anthropic:ListWorkspaces",
  "Resource": "*"
}
```